**Q: Once Claude generates a SketchUp model, is it locked, so that the only way to change it is to start over with a new prompt?**

A: No, models made with the Trimble SketchUp connector for Claude can be revised. There are two places to look at a result: a preview in Claude, or the model opened in SketchUp. The purposes given for these are evaluating the model, iterating on it or modifying it manually. You can also keep working with Claude and SketchUp together to refine model versions as desired. For a site concept, for instance, you might preview the first version in Claude, iterate to a second one, then open that in SketchUp and make manual changes.